Why would a newer version of Claude's web search tool lack, by default, a data-handling eligibility that the tool otherwise has? The reason is dynamic filtering, the code-based filtering of search results. Because `web_search_20260209` and its successors use it, they start out ineligible for HIPAA readiness, Legacy ZDR and EFS ZDR (ZDR means zero data retention). The tool on `/v1/messages` is otherwise eligible for HIPAA readiness and for ZDR, the latter with restrictions for Covered Models. To disable the filtering, add one field to the tool:

```json
"allowed_callers": ["direct"]
```